**A 400 error when setting a customer-held EFS key or bucket**

A 400 error is the response a platform gets if it tries too early to put an end customer's own key or bucket on their user profile. The call fails this way while Anthropic's approval of the end customer is outstanding, or while the customer has yet to prove ownership of the Google Cloud project where the resource lives. Both requirements apply to the beta data controls API, used with Enterprise Frontier Safeguards (EFS) on Claude Models on Google Cloud (Google managed).